Interleaved thinking, Claude's reasoning between tool calls, comes with a rule for Messages API tool loops: send each of Claude's responses back whole, including its thinking blocks, when you return the next tool result. The response goes into `messages` as the `assistant` turn, followed by a `user` turn containing the `tool_result`. Extracting only the `tool_use` block and leaving the thinking blocks out does not follow this rule.